A language-learning site shows "You declined to share your account" whenever a Claude login comes back unsuccessful. A learner writes in, confused, because she never declined anything.

The message assumes too much. With Sign in with Claude, a Beta Service, `auth.claude.com` sends `error=access_denied` to the redirect URI when a user declines, and it sends the same value when the user can't approve the request. The value alone doesn't separate the two cases. Whenever a callback contains `error`, the back end should stop and say only that the sign-in didn't complete. The check comes after those for `state` and `iss`. In Python, with the callback's query parameters in `params`:

```python
if "error" in params:  # for example access_denied
    raise PermissionError(params["error"])
```

The site catches that exception and shows "Your sign-in didn't complete."